**Where to report a problem when feedback is switched off**

Raj administers Claude Code for an engineering department whose policy turns off the `/feedback` command. For months, developers who hit a bug and tried the command came to him, because the message they saw pointed them to an organization admin.

Claude Code 2.1.302, released October 16, 2026, changed that message. When an organization's policy turns off `/feedback`, the message shown points to GitHub issues instead of an organization admin. A developer on that version who types

```
/feedback
```

under such a policy is directed to GitHub issues.

What changed was the message; the command stays off wherever the organization's policy disables it. If developers still arrive at Raj's desk citing the old text, he can ask them to run `claude --version` and compare it with 2.1.302.